**The Java version decides the executor for blocking Claude callbacks**

Before choosing where blocking async callbacks should run, check the runtime. From Java 21 on, virtual threads exist, and an Anthropic Java SDK client can be given `Executors.newVirtualThreadPerTaskExecutor()`. A service still on Java 17 or Java 11 has no virtual threads and uses a cached thread pool instead, as shown below. In both cases the executor is passed to `completionExecutor`, which the latest Java SDK version provides.

```java
AnthropicClientAsync client = AnthropicOkHttpClientAsync.builder()
    .fromEnv()
    .completionExecutor(Executors.newCachedThreadPool())
    .build();
```